**I'm new to this and a bit confused. With the pptx skill from anthropics/skills, one deck gave me `slide-1.jpg` and another gave me `slide-01.jpg`. Did I change something by accident?**

The difference comes from the length of the decks. According to the pptx skill in Anthropic's anthropics/skills repository, `pdftoppm`, the Poppler tool that turns the deck's PDF into JPEG images, zero-pads its filenames based on page count. A deck under 10 pages gets names like `slide-1.jpg`. One with 10-99 pages gets `slide-01.jpg`, and one with 100 or more pages gets `slide-001.jpg`.

The skill's other commands match all three forms with the pattern `slide-*.jpg`. For example, `ls -1 "$PWD"/slide-*.jpg` prints the real filenames whichever padding `pdftoppm` used.